**`CLAUDE_STREAM_IDLE_TIMEOUT_MS` for long-thinking failures**

`CLAUDE_STREAM_IDLE_TIMEOUT_MS` is the Claude Code variable to raise in a Claude apps gateway policy when turns fail after long thinking and the proxy logs one or two roughly 12.5-minute requests followed by a run of `504` errors. This applies to upstreams other than `provider: anthropic`, which has a separate procedure. This `gateway.yaml` example adds the entry to a `match: {}` policy keyed `cli`:

```yaml
managed:
  policies:
    - match: {}
      cli:
        env:
          CLAUDE_STREAM_IDLE_TIMEOUT_MS: "1800000"
```

By default, the first policy that delivers settings turns off most MDM and `managed-settings.json` settings.